**I disabled a plugin in my user settings, so why is it still on in this repo?**

*The project's `.claude/settings.json` enables `code-formatter@team-tools`. I set it to `false` in `~/.claude/settings.json` and Claude Code ignores me.*

Project settings take precedence over a `false` in user settings, so the repository's `enabledPlugins` entry wins. To opt out, set the plugin to `false` in local settings, `.claude/settings.local.json`:

```json
{
  "enabledPlugins": {
    "code-formatter@team-tools": false
  }
}
```

This works when project settings are what enable the plugin. If your organization's managed settings enable it, the plugin stays on regardless, because managed settings override local settings in Claude Code.